Udemy Business MCP, listed in the Claude plugin marketplace as Udemy Business, is aimed at employees. Udemy says they discover and access expertly curated courses through personalized search and recommendations. The company's listing goes on to claim that this enables just-in-time learning in the flow of work, and that it does so with enterprise-grade security and scalability.